Nightly refactoring runs for a brewery's inventory tool have been going for months. A new hire assumes each conversation disappears when its run finishes and is surprised to find the old ones still around.

Sessions in Claude Managed Agents are stateful resources, including sessions with a GitHub repository mounted. Their transcripts persist until you delete them, so the team can revisit old runs and has to delete any it no longer wants.

Claude Managed Agents is not eligible for zero data retention (ZDR). The one exception is self-hosted Managed Agents under Legacy ZDR.

The new hire adds the release status to the team's notes as well. The feature is in beta and uses the header `managed-agents-2026-04-01`. It is offered in beta on three platforms: the Claude API, Claude Platform on AWS, and Claude Models on Google Cloud (Anthropic managed).